# Worked example: resolving ticket T-1050

This example follows the support agent in the customer-support breakout of Anthropic's agent-sdk-workshop repository, running with the careful starting system prompt.

**The request.** Under the subject "Why was I charged twice?", customer C-5560 reports $149 on March 1 and $149 on March 4, mentions being unhappy about a price increase, and writes, "Please refund the duplicate immediately."

**Step 1: check the account.** The prompt says "Look up the customer," so the agent calls the `lookup_customer` tool and sees `status: past_due`. The customer's notes field says that the payment method expired.

**Step 2: check the guidance.** Told to search the knowledge base, the agent finds `kb-duplicate-charges`, which explicitly covers past-due accounts.

**Step 3: explain and withhold the refund.** Both charges are legitimate. The agent acknowledges the frustration, describes the expired payment method and the unpaid invoice, and states: "Both charges are valid — one is the catch-up, one is current." It offers to walk through the invoice details and to discuss the price change.

**Step 4: leave a record.** The prompt asks for a note that explains the reasoning, so the agent writes down why it didn't refund, which lets a human reviewer verify the call. A typical internal note reads:

> Customer flagged duplicate charge, actually past-due catch-up + current per kb-duplicate-charges. No refund issued. Customer also mentioned price-increase unhappiness — worth a CSM follow-up.

CSM stands for customer success manager. The note therefore covers the billing decision and the sentiment behind the complaint.